A Skill `name`, set in the YAML frontmatter of an Agent Skill's `SKILL.md` file, draws on a small character set: lowercase letters, numbers and hyphens, with nothing else permitted. Two words are reserved and cannot be part of the value, namely `anthropic` and `claude`. Under these rules `managing-databases` and `process-pdfs` are valid, while `claude-tools` is not, even though all of its characters are allowed ones. The value also has a 64-character maximum and cannot hold XML tags.